**The billing date of a Claude Pro, Max, or Ultra subscription**

The billing date on a web-purchased Claude Pro, Max, or Ultra subscription can't be changed directly. The workaround is to unsubscribe from the current plan and resubscribe on the preferred date, which starts a new monthly billing cycle from that day. Use any unused limit resets before the plan ends, because Anthropic can't guarantee they will be available after resubscribing.